**What the Get Artifact Activity endpoint measures**

The Claude API reports an organization's artifact creation through `GET /v1/organizations/analytics/artifacts`, known as Get Artifact Activity. One call covers one day, and the API key that makes it needs the `read:analytics` scope. The response is a cube: activity is split along two dimensions, `artifact_type` and `is_shared`, and each row of the `data` array is one bucket of that cube.

The first dimension, `artifact_type`, holds a canonical MIME type. `text/markdown`, `application/vnd.ant.react` and `image/svg+xml` are examples, and the value can also be `other`. Artifacts from Claude Code and Cowork report as `text/html`.

The second dimension, `is_shared`, is a boolean that tells whether the bucket's artifacts have ever been shared. For Claude Code and Cowork, an artifact becomes shared as soon as someone other than its creator may open it, whether that is a set of named members, the whole organization, or anyone with the link.

Three numbers describe each bucket:

- `artifacts_created_count` is how many artifacts were created in the bucket on the requested day.
- `distinct_user_count` is how many different users created them.
- `published_artifacts_created_count` is how many of those artifacts have been published.

Publishing is narrower than sharing for Claude Code and Cowork artifacts, where published means open to anyone with the link. A Cowork artifact opened to three named colleagues is shared but not published. Because the published figure counts a subset of the created artifacts, it never exceeds `artifacts_created_count`.